SuperLawyer, Law&Company's AI legal assistant for South Korean lawyers, runs on a flexible architecture that can accommodate various AI models. The design allows easy updates to system prompts and experiments with diverse data implementations. Anthropic's case study says that developing the initial architecture required significant effort, while implementing Claude within it proved straightforward. At the time of the case study, the team was continuing to fine-tune Claude's system prompts to optimize performance according to its standards.